Priya, a data engineer, is looking through an add-on for Claude Code before her team adopts it. She sees scripts, server settings and plain-language instruction files, and wants a way to sort them by how they could affect her laptop.

A Claude Code plugin can carry two kinds of content. The first kind runs code on her machine with her user privileges: hooks, monitors, mods, MCP and LSP servers, and executables in the `bin/` directory. The second kind enters Claude's context as instructions: skills, commands and agents. Those instructions influence what Claude does with the tools it already has, so they belong in her review too.

After cloning the repository that holds the plugin, she can print a `Component inventory` without starting a session:

```bash
claude --plugin-dir <plugin directory> plugin details <plugin name>
```

It lists skills and commands, agents, hooks with their events, and MCP and LSP servers.